**A flag saved once doesn't reach the next session**

A brewery's production app uses Claude Managed Agents to run long fermentation forecasts. Yesterday a test session chatted freely while a forecast ran. Today's new session goes quiet until the forecast tool returns, and the developer assumed the behavior had carried over.

The feature involved is async tools, which let the agent keep working and answer messages during tool calls. It's turned on for one session at a time, in the request that creates that session, so each new session that needs it must include this field:

```json
{
  "async_tools": {"type": "enabled"}
}
```

The request also needs the beta header `managed-agents-2026-04-01`. Async tools are in beta on select models, such as Claude Sonnet 5.6. Before enabling them, check the client: it has to answer each tool call that waits on it as soon as that call's event arrives.